Beatriz is adding follow-up questions to a travel-planning script and has started writing a converter to reshape Claude's replies before sending them back. She can delete it.

The assistant message that Amazon Bedrock returns is formatted exactly like a user message, with a role and a content list; only the role differs. A longer conversation is built by alternating user and assistant messages over chained requests. In Python with boto3 and the Claude Haiku 4.5 inference profile:

```python
import boto3

client = boto3.client("bedrock-runtime", region_name="us-west-2")
model_id = "us.anthropic.claude-haiku-4-5-20251001-v1:0"

first = {"role": "user", "content": [{"text": "Suggest a city to visit."}]}
response = client.converse(modelId=model_id, messages=[first])
reply = response["output"]["message"]

follow_up = {"role": "user", "content": [{"text": "What should I see there?"}]}
response = client.converse(modelId=model_id, messages=[first, reply, follow_up])
```

Because `reply` already has the shape of a message, Beatriz places it between her two user messages unchanged.